**The coefficients 298, 409, 100, 208 and 516**

The weight 298 multiplies C (Y − 16) in all three colour channels. Red adds 409 times E (V − 128), blue adds 516 times D (U − 128), and green subtracts 100 times D and 208 times E. Every sum gains 128 before a right shift by 8.

```cpp
int R = (298 * C + 409 * E + 128) >> 8;
int G = (298 * C - 100 * D - 208 * E + 128) >> 8;
int B = (298 * C + 516 * D + 128) >> 8;
```

This is the ITU-R BT.601 integer conversion in `ConvertYUV420ToRGB`, the Zoom Video SDK example from the partner-built Zoom plugin in Anthropic's knowledge-work-plugins GitHub repository.